A number range such as "5 to 7 themes" is a prompting technique for synthesizing customer feedback in Claude Cowork. Setting the range forces real clustering, where otherwise the result could be a forty-row list of tags. With only a few themes, the Voice of Customer brief fits on one page, and the roadmap conversation stays on the top signals.